Cryptographic signatures are the Claude API's means of verifying that a thinking block is authentic. A thinking block holds the reasoning that Claude generates when thinking is enabled. The signature matters in practice during tool use: when an application posts tool results, it includes the entire unmodified thinking block that accompanied the tool request, and the signature is part of what it includes.